A recruiter named Jonas keeps thirty tabs open all day. He wants an assistant to read some web pages and fill in a form for him, but he doesn't want it clicking around in the window he is using, and he would rather not install anything new.

Claude Cowork, Anthropic's product for delegating tasks to Claude, includes a built-in browser for this case. When a task requires opening a site, reading a page or filling a form, Claude opens a browser in the Cowork side panel instead of using Jonas's browser, and he keeps working in the meantime. No installation is needed. The built-in browser is separate from his own browser, his logins and his tabs.